# Tiers, aliases and effort caps in Claude Desktop on 3P

A tier alias is a short name such as `opus` or `sonnet` that refers to a class of Claude model instead of one exact ID. In Claude Desktop on 3P, attributes on the entries of `inferenceModels`, the list of models for the picker, decide which model an alias reaches and what that model offers.

`anthropicFamilyTier` declares the tier that an entry stands in for. It accepts `sonnet`, `opus`, `haiku`, `fable` or `mythos`. Where several models share a tier, the alias goes to the first one listed unless another entry sets `isFamilyDefault`.

```json
[
  {"name": "acme-opus-a", "anthropicFamilyTier": "opus"},
  {"name": "acme-opus-b", "anthropicFamilyTier": "opus",
   "isFamilyDefault": true,
   "behavesAs": "claude-opus-4-8",
   "maxEffort": "medium"}
]
```

In this gateway list, `opus` resolves to `acme-opus-b`, even though `acme-opus-a` comes first.

A tier tag does not say which version stands behind an ID. That is the job of `behavesAs`, which names the Claude model behind an ID the app cannot identify and passes on that model's effort levels and limits. The value may carry a region prefix, a date or upper case. A family name that lacks `claude-`, like `sonnet-5`, is ignored, and the picker also ignores a model unknown to Claude Desktop.

`maxEffort` then caps the entry at `low`, `medium`, `high`, `xhigh` or `max`. Levels above the cap are hidden and never requested, and an unrecognized value is treated as low. A separate attribute, `labelOverride`, sets the picker name; left blank, the name is formatted from the ID.